How much faster can a new feature reach customers once engineers hand work to an AI coding tool? A finance analyst building a business case wants a measured figure, with its units, from a named company. Anthropic's case study on Rakuten supplies one. Rakuten's engineering teams using Claude Code saw their average time to market for new features fall from 24 working days to 5 days, a 79% reduction. The analyst should note that this is an average for new features, and that the starting figure counts working days. Manoj Desai, Manager at Rakuten's AI Empowerment Section, said: "Our time to market has been significantly brought down because Claude Code gives us those super powers to make executions much, much faster."